There is one channel setup error in the Claude Tag API after which the returned channel ID should not be trusted. It occurs when another change overlaps the setup request and might have removed or replaced the Slack channel. No setting gets stored, with the reply mode exception as the only carve-out, and the recovery is to resend the setup request if it is still needed. The beta API, which serves Claude Enterprise organizations only, marks this case with status `409` and the code `slack_channel_set_up_settings_conflict`.